Picking out what can be downloaded from a Claude Managed Agents session takes a scoped query and a filter. The filter is needed because mounted inputs share the listing with output files; entries whose `downloadable` field is false get dropped. In the TypeScript SDK the query itself is `client.beta.files.list`, with `scope_id` set to the session's ID and the Managed Agents beta named in `betas`.

```typescript
const listing = await client.beta.files.list({
  scope_id: session.id,
  betas: ["managed-agents-2026-04-01"],
});
const toDownload = listing.data.filter((f) => f.downloadable);
```